**Q: Our finance dashboard has used the same usage and cost reports through the Anthropic TypeScript SDK for a while. Those are still the current ones, right?**

Possibly not. Version 1.2.0 of the Anthropic TypeScript SDK, released on 2026-10-23, added usage and cost reports by dimension and marked the older reports as legacy. If your dashboard predates that release, check whether it calls the older reports.

The usage and cost reports grew again in version 1.7.0 (2026-11-09), which added filtering and grouping by parent organization. Separately from reporting, 1.2.0 was also the release that added support for message threads.